**A coach that remembers last week's run**

Runners using a marathon-training app tell its Claude API coach about a sore knee, their target pace and their rest days. The developer holds these notes in a variable inside the server process. Whenever the server restarts or a runner opens a new chat, the notes vanish.

The memory pattern fixes this because the state lives in files. With the memory tool, Claude reads and writes a `/memories` directory, and what it saves there survives process restarts and is available in later sessions. Memory is a client-side tool: Anthropic defines it, the app's harness executes it, and the developer implements the storage backend.

Context editing and compaction would not help. The first clears stale tool results and thinking blocks, the second summarizes earlier context near the window limit, and both work inside a single session only.